`ANALYZE` is the last step of the database swap in a self-hosted Claude Managed Agents restore. It rebuilds the statistics that PostgreSQL uses to plan queries, and it runs after both databases are renamed. The Docker Compose form is:

```bash
docker compose exec -T postgres sh -c 'psql -U "$POSTGRES_USER" -d "$POSTGRES_DB" -c ANALYZE'
```

On Kubernetes, connect to `<database>` as `<role>`, the names in your connection string, and run `ANALYZE;`. Warnings about system tables can be ignored there.